A developer may want to take only part of the diff that results from hill-climbing a Claude-powered app on an eval. To support that choice, the `/claude-api hillclimb` report enumerates whatever is applied to the codebase right now, quoting the single-sentence rationale recorded in each round's `change.md`. Repairs to broken behavior, for instance a parameter the target model answers with an error, are labeled `[REQUIRED]`. Optional adjustments that raised the score but can sensibly be turned down are labeled `[TUNE]`.